### Checking that all discovered skills reached Claude Code's skill listing

A developer who suspects that a discovered skill was left out of Claude Code's skill listing can test this from the TypeScript Agent SDK. The check is to call `getContextUsage()` and compare two counts on the response's optional `skills` object, namely `skills.includedSkills` and `skills.totalSkills`.

```typescript
// q is the Query object that query() returned
const { skills } = await q.getContextUsage();
if (skills && skills.includedSkills !== skills.totalSkills) {
  console.log("Some discovered skills are not in the listing");
}
```